**Could someone show a complete Rust program that pulls fields out of an email with Claude and gives me a struct?**

Here is one using the Claude Rust SDK's structured outputs with Claude Opus 5.6. It derives `Deserialize` and `JsonSchema` on the struct, builds the request, and calls `parse()` with the struct as its type.

```rust
use anthropic::{
    Client,
    types::messages::{MessageCreateParams, MessageParam, Model},
};
use schemars::JsonSchema;
use serde::Deserialize;

#[derive(Debug, Deserialize, JsonSchema)]
struct ContactInfo {
    name: String,
    email: String,
    plan_interest: String,
    demo_requested: bool,
}

#[tokio::main]
async fn main() -> anthropic::Result<()> {
    let client = Client::from_env()?;
    let question = MessageParam::user(
        "Extract the key information: Ana Ruiz (ana@example.com) wants an Enterprise demo.",
    );
    let params = MessageCreateParams::builder()
        .model(Model::ClaudeOpus5_6)
        .max_tokens(1024)
        .messages([question])
        .build();
    let response = client.messages().parse::<ContactInfo>(params).await?;
    println!("{:?}", response.parsed_output?);
    Ok(())
}
```

Notice the two `?` operators near the end: one follows `.await`, and the other follows `response.parsed_output`, which holds the deserialized `ContactInfo`.